While reviewing a colleague's new demo, an Anthropic DevRel team member notices that it pulls in several libraries, one of them under a license that is not permissive. She checks how these should be recorded.

The README template for entries in claude-code-playground prescribes a Dependencies table with one row per runtime or build dependency:

```markdown
| Name | Version | License (SPDX) | Source |
| --- | --- | --- | --- |
| ... | ... | ... | ... |
```

The license column takes the SPDX identifier, a short code for the license such as MIT, Apache-2.0, BSD-3-Clause or ISC. Anything that is not permissive has to be flagged in the pull request, so she asks her colleague to call out that library there. An entry with no dependencies at all writes "None".